A facilities safety lead at a manufacturer asks a developer which emergency address and location lists Zoom Phone can report, for both people and desk phones. The Dashboard tag of the Zoom Phone API has six GET endpoints under `/phone/metrics/emergency_services/`:

```
default_emergency_address/users      listUserDefaultEmergencyAddress
detectable_personal_location/users   listUserDetectablePersonalLocation
location_sharing_permission/users    listUserLocationSharingPermission
nomadic_emergency_services/users     listUserNomadicEmergencyServices
realtime_location/devices            listPhoneRealtimelocation
realtime_location/users              listUserRealtimeLocation
```

Five of them end in `users`. They list default emergency address users, detectable personal location users, users' permission for location sharing, nomadic emergency services users, and real-time location for users. The exception is `realtime_location/devices`, which lists real-time location for IP phones. The developer can find all six in `skills/rest-api/references/phone.md`, the Phone reference of the partner-built Zoom plugin in Anthropic's knowledge-work-plugins repository.